Hands-off work in Claude Code needs two kinds of check: one on intent while Claude is running, and one on correctness when it is done. Auto mode supplies only the first, because its classifier model reviews most actions beforehand for overreach and does not catch code that fails to work. The second check comes from pairing auto mode with a stop hook, set up to run the tests after Claude finishes.